`whiteboard_export:write` ("Create my whiteboard export data") and `whiteboard_export:write:admin` ("Create account's whiteboard export data") are classic Zoom OAuth scopes that each carry a single API, Create whiteboard export. The reference in the partner-built Zoom plugin for Claude does not list the later export steps under them. Get whiteboard export generation status and Download whiteboard export belong to `whiteboard_content:read` or `whiteboard_content:read:admin`.